**Lab exercise: printing footnotes from Claude API citation objects**

*Goal.* Write a Python function that turns a citation returned by the Claude Messages API, held as a dictionary, into a one-line footnote.

*Background.* With citations enabled on a document, Claude's answer carries objects that locate the supporting passages. The unit of location follows the document type: 0-indexed characters for plain text, 1-indexed pages for a PDF, and 0-indexed blocks for custom content. This exercise covers the first two.

The citation's `type` tells you which kind of document it came from. A `char_location` citation comes from plain text and has `start_char_index` and `end_char_index`. A `page_location` citation comes from a PDF and has `start_page_number` and `end_page_number`. Both end values are exclusive, so the last position included is one below the end.

*Solution.*

```python
def footnote(c):
    if c["type"] == "char_location":
        where = f'chars {c["start_char_index"]}-{c["end_char_index"] - 1}'
    elif c["type"] == "page_location":
        where = f'pages {c["start_page_number"]}-{c["end_page_number"] - 1}'
    else:
        where = "see block indices"
    return f'[{c["document_index"]}] {c["document_title"]}, {where}: "{c["cited_text"]}"'
```

*Check.* A PDF citation with `start_page_number` 1 and `end_page_number` 2 prints `pages 1-1`, because it covers the first page only.

*Discussion.* The last line needs no branching, since `document_index`, `document_title` and `cited_text` appear in both citation types. The `cited_text` value is the exact text being cited, and it doesn't count toward output tokens, so the quotation in each footnote adds nothing to that count.

Chunking explains what the quotations are built from. Plain text is divided into sentences automatically. A PDF first has its text extracted by the API and is then divided into sentences as well, even though its locations are given in pages. Custom content is left in the blocks you supplied, with no further splitting.